**Do Managed Agents and the Messages API compact on the same models?**

*Experienced with both products. Is there any model where compaction exists in one and not the other?*

Exactly one: Claude Haiku 4.5. Compaction, the beta feature that replaces older context with a summary, reaches Claude Haiku 4.5 only through Managed Agents, on the Claude API, Claude Platform on AWS, and Claude Models on Google Cloud (Anthropic managed). Messages API threshold compaction, the kind enabled with a `compact_20260112` edit, doesn't support it.

On each of those three platforms, take that platform's Messages API model list, add Claude Haiku 4.5, and you have its Managed Agents list. If you need a Haiku model with compaction on the Messages API, Claude Haiku 5.5 is supported on all three.